**Q: Strict tools and ZDR on the Claude API: same rules as structured JSON responses, or different?**

The rules are the same. Strict tool use, which you turn on by setting `strict: true` on a tool, goes through the same grammar pipeline as structured outputs, the feature that makes Claude's response follow a JSON schema. As a result, the zero data retention (ZDR) terms of structured outputs cover strict tools too, and that eligibility is "qualified." In practice, your prompts and Claude's outputs are not stored, and only the JSON schema is cached, for up to 24 hours since it was last used. Restrictions apply to Covered Models here as well.